**We route Claude Code through an internal LLM proxy and auto mode says "this session isn't eligible." Could the proxy be to blame?**

Very likely; a gateway or proxy between Claude Code and the API is the most common cause. The notice means auto mode's server-side checks aren't reaching the session. A proxy breaks them when it strips or rewrites request headers, drops request fields it doesn't recognize, or edits responses. With altered requests, the server never receives the request for checks. With altered responses, Claude Code never receives the results. Read the notice closely: when your configuration or the responses identify the gateway, the notice names it. An unnamed gateway can still be the cause, since Claude Code names only one it can identify.